When you already have a Claude Code CLI session open and want something polled quickly while that session is up, the repeated check can run in the session itself. The command for this is `/loop`. A task that should run even with your computer off is a different need, and Claude Code's cloud scheduled tasks are the better fit for it.